`stdouttrace.New` builds an OpenTelemetry exporter, the component that outputs finished spans, which prints them to the console. For the Anthropic Go SDK, it is attached to a tracer provider with `sdktrace.WithSyncer`. The provider and a trace context propagator are then registered globally, and the client is created last.

```go
exporter, err := stdouttrace.New(stdouttrace.WithPrettyPrint())
if err != nil {
    panic(err)
}
provider := sdktrace.NewTracerProvider(sdktrace.WithSyncer(exporter))
defer provider.Shutdown(ctx)
otel.SetTracerProvider(provider)
otel.SetTextMapPropagator(propagation.TraceContext{})

client := anthropic.NewClient()
```